# Comparing the effects of clearing `enabled`, `guest_policy` and `environment_id`

In the Anthropic Terraform provider (public beta), the `anthropic_beta_claude_tag_slack_workspace` resource manages the Claude Tag settings of a connected Slack workspace. A setting that the `settings` argument leaves out is cleared and then inherited. Three settings carry specific warnings, and they differ in what can go wrong.

**`enabled`, which says whether Claude is on.** Clearing it can work in either direction: Claude can come on in a workspace where it was off, or go off in one where it was on. The provider's documentation therefore says to set `enabled` to the value wanted. One case involves spending. A workspace connected in claude.ai stores `enabled = false` until Claude Tag is launched there, and clearing that value can turn Claude on before the setup has saved a monthly spend limit for Claude Tag. The documentation says to check the limit in claude.ai, in Settings under Usage.

**`guest_policy`, which says what Claude does in a channel while a Slack guest is in it.** Removing a stored policy of `restrict` can let Claude answer in the workspace's channels with a guest present. The API can also refuse to clear this setting.

**`environment_id`, the environment that Claude's sessions run in.** When it names a restricted runner pool, the API refuses to clear it.

The two refusals differ in certainty: for `guest_policy` a refusal is possible, while for a restricted runner pool the API does refuse. Their result is the same. The apply fails, nothing changes, and the remedy is to add the stored value to `settings`.